The continuation code in a pottery studio's glaze-compendium generator crashes now and then. It assumes that every response from the Claude API that stops early includes a token for picking up the rest, and it reads that value without checking. The crash showed up on a brief entry about a single glaze.

The assumption is the bug. With Resumable Messages, the beta feature enabled through the `resumption-2026-10-08` header, the API can pause a turn and return a resumption token, the value that a later request sends to continue the turn. That can happen at three stopping points: `max_tokens`, the server timeout, and `pause_turn`. A token is possible there, not promised. Resumable Messages target long responses, so a short response might arrive without one. The generator should confirm that a token is present before it resumes, and have a separate path for responses that lack it.